**Collecting logs from Claude Desktop on 3P**

Someone gathering logs from Claude Desktop on third-party (3P) has to know the operating system first. For a Windows or Linux device, look inside the application-data directory, meaning `%LOCALAPPDATA%\Claude-3p\` for Windows and `~/.config/Claude-3p/` for Linux. A Mac doesn't keep the logs with the application data, so the place to check on macOS is `~/Library/Logs/Claude-3p/`.